**Setting up Claude Code GitHub Actions with a cloud provider: the four parts**

Claude Code GitHub Actions with Amazon Bedrock, Google Cloud's Agent Platform, or Microsoft Foundry takes four setup steps after the prerequisites are met:

1. Choose a GitHub identity, through which the action pushes commits and posts comments.
2. Create the cloud-side trust configuration, so that the cloud trusts the workflow's OpenID Connect (OIDC) token.
3. Add the repository secrets for the provider.
4. Create the workflow file, such as `.github/workflows/claude.yml`.